A manifest in a plugin folder can suggest that the plugin works on its own, but one of Claude Code's built-in mods carries a manifest only so that its folder looks like those of other plugins. Installing it, or pointing `--plugin-dir` at it, is not how it is meant to be used; the CLI seats it itself. The mod in question is `telemetry`, the analytics plugin.